Two engineers in different time zones are assembling the timeline of an overnight outage for a training exercise. One has noted events as "about 2am", the other has used her own local clock, and the entries don't line up. They need to know which format the finished report expects.

Their exercise is Anthropic's "Ship Your First Managed Agent" workshop sample, where a fictional e-commerce team keeps its rules for postmortems (written incident reviews) in `memory-seed/postmortem-conventions.md`. The rule on time is one line: "Times are UTC, written HH:MM:SS." Each entry is therefore converted from local time to Coordinated Universal Time and written as hours, minutes and seconds separated by colons. An event at seven minutes past two UTC appears as 02:07:00.